**I heard Claude Code has a spell checker. Will it flag typos in my README and in what Claude writes back?**

No. Spell checking in Claude Code covers only the text in the prompt input box, where it can underline misspelled words while you type. It never examines your files or Claude's replies, so typos in a README won't be marked.

The feature is also off by default, so you see no underlines until you enable it through the `spellcheck` setting. Even when it's on, Claude Code checks nothing while the input box is in shell mode, in `Ctrl+R` history search, or in voice dictation. Nothing is checked in screen reader mode either.